**Why sandbox pod addresses must reach the gateway intact**

Pod addresses are how the egress gateway of self-hosted Claude Managed Agents distinguishes sandboxes on Kubernetes. This gateway is the proxy that puts real secrets into sandbox requests in place of placeholders. A cluster network that alters those addresses along the way breaks the requirement that the gateway see them as they are. One source of such rewriting is kube-proxy running with `--masquerade-all`. Address rewriting is the likely cause when all requests fail with a `503` error.